Progress updates differ from interleaved thinking in purpose, although both occur between tool calls. A progress update is a short note for the person watching the agent, covering what Claude found and what it does next; its display setting is a Messages API beta on models such as Claude Opus 5.6. Interleaved thinking is Claude's reasoning. Neither one excludes the other, so a single response can hold interleaved thinking alone, progress updates alone, or the two together.